**Making Claude Code runs consistent across CI machines**

CI needs each machine to start Claude Code identically. That happens when nothing is discovered automatically: no CLAUDE.md file, MCP servers, plugins, skills or hooks. Claude keeps three tools (Bash, file read and file edit), and any further configuration arrives through flags such as `--mcp-config` or `--settings`. Startup also takes less time. The flag that produces this is `--bare`. It comes with one prerequisite: `ANTHROPIC_API_KEY` has to be set first, since a subscription login is not used in bare mode.